Before a weekly review, a data analyst at a logistics firm has to put together a view of how the dispatch agent performed and leave notes for colleagues. He already has a coding assistant open and wonders whether it can only read the monitoring data or can also change things.

The firm uses Raindrop, and Raindrop's MCP server (the connection between a coding assistant and a Raindrop org) includes tools that create, edit, annotate, and delete:

```
create_dashboard
edit_dashboard
annotate_dashboard
annotate_items
create_memory
delete_memory
```

For the view itself, the relevant names are `create_dashboard` and `edit_dashboard`. For notes there are `annotate_dashboard` and `annotate_items`. Memory, one of the kinds of Raindrop data that the server can query, has its own pair, `create_memory` and `delete_memory`.